**Who besides a Primary Owner can manage Primary Owners**

In Claude for Government, an ordinary Owner cannot grant or remove the Primary Owner role or change a Primary Owner's seat tier. As long as the organization does not manage its own billing account, though, a person outside the organization's role list can do both. That access is not among the organization roles, because it is a separate tenant-level membership handled on the **Admins** page. The person holding it is a tenant administrator.